**How do I code-review what the prompt audit produces?**

*Every prompt change on our team goes through review. If `/claude-api prompt-audit` in Claude Code hands back a brand-new prompt, nobody can check it properly.*

You get a patch, so normal review works. The command returns three things: a report of its findings, its proposed edits as a diff, and a list of what it chose to leave untouched.

That last list is useful for reviewers, since it shows which parts were kept on purpose. When Anthropic ran the command on an example support-desk prompt and its request code, it left the refund window, the tone requirement, and the quality bar as they were. Your reviewers read targeted hunks instead of comparing two full prompts.